**Six mistaken beliefs about Claude API limits, corrected**

1. *"Staying under my requests-per-minute number means I won't be rate limited."* Enforcement can happen over shorter intervals. A limit of 60 requests per minute might be applied as 1 request per second, so a short burst can trigger rate limit errors.

2. *"Every organization begins with the standard limits."* An organization that is new or has limited usage history may start in the Evaluation tier, which has lower limits as a measure against fraud and abuse. Those limits rise automatically as usage history builds.

3. *"Only Anthropic can set limits."* The API enforces service-configured limits at the organization level, and an organization can also set user-configurable limits for its workspaces.

4. *"I learn my monthly spend cap only by hitting it."* The cap, which is the most an organization can spend on the API in a calendar month, is visible under Spend limits in the Claude Console (`platform.claude.com/spending/spend-limits`). An organization can set its own spend limit there too.

5. *"Going through AWS or Google Cloud removes the spend cap."* The caps for the Start, Build and Scale tiers also apply on Claude Platform on AWS and on Claude Models on Google Cloud (Anthropic managed), even though the Console shows **Custom tier** for every organization on those platforms. How spend is counted and how the cap is raised differ by platform.

6. *"Claude Platform on AWS behaves exactly like the direct API."* The same rate limits apply there, but billing and limit management differ, and fast mode is not available on Claude Platform on AWS.